# Troubleshooting Claude Code in a dev container

These entries apply when Claude Code is installed in a dev container (an isolated Docker environment defined in `.devcontainer/devcontainer.json`) through the Claude Code Dev Container Feature.

## The build stops with `Failed to install Node.js and npm`

When the base image lacks Node.js, the Claude Code feature installs it on its own, and this message means that attempt failed. Put the Node feature into the `features` block, positioned above the Claude Code entry:

```json
"features": {
  "ghcr.io/devcontainers/features/node:1": {},
  "ghcr.io/anthropics/devcontainer-features/claude-code:1.0": {}
}
```

Then rebuild. VS Code does this with **Dev Containers: Rebuild Container** in the Command Palette, which opens with `Ctrl+Shift+P` on Windows and Linux and `Cmd+Shift+P` on Mac. In GitHub Codespaces, the Dev Containers CLI or a different IDE, trigger that tool's rebuild action.

## Anthropic sign-in opens no browser, or ends in a `localhost` connection error

Both symptoms have the same workaround. Look above the paste prompt in the terminal for the login URL, copy it into your browser and sign in there. The browser displays a code, which you paste into the terminal prompt.

## The Claude Code version changed although the feature says `:1.0`

This is the expected behavior. The `:1.0` tag fixes the version of the feature's install script and has no hold on the Claude Code release. The feature fetches the latest Claude Code, and by default Claude Code keeps updating itself inside the container afterwards. Pinning the CLI version or disabling auto-update is configured separately from that tag.